# Decision guide: which scopes to request when signing in with Claude

Signing in with Claude (beta) has four scopes: `openid`, `email`, `profile` and `offline_access`. Choose by what your app needs from the token response.

**Do you need to know who signed in?** Request `openid`. It is the condition for receiving `id_token`, the one response field that identifies the person. The `access_token` can't stand in for it: that `Bearer` token expires in 1 hour (`expires_in` is `3600`), and sign-in doesn't use it. Read the response's `scope` field to see what was granted.

**Do you need an address or a name?** Add `email` to get the `email` claim, and `profile` to get `name`. Both scopes need `openid`. Even with `profile`, an account without a name yields no `name` claim.

**Will you need a current ID token later?** Add `offline_access`, after turning on **Offline access** on the app's **Permissions** tab. Without this scope there is no `refresh_token`, and no `refresh_token_expires_in`, the field that counts the refresh token's remaining seconds.

Weigh one consequence if people use several devices. When two sign-ins by one person both have `offline_access` and nothing but sign-in scopes, the later one can end the earlier tokens, wherever they are stored. The earlier refresh token fails from the code exchange onward, and the earlier access token within a few minutes.

**Will some refreshes need less?** A refresh may carry a narrower `scope`, drawn only from what the person approved. Narrowing is reversible: omit `scope` on a later refresh and you receive all approved scopes that remain turned on for your app.